A biophysicist who measures binding for a living receives computed scores and is asked whether a higher number predicts a tighter grip. For the Binder Gauntlet screen, in Anthropic's life-sciences repository, it does not: the score is structure-predictor confidence, not affinity. It is the mean interface confidence (ipSAE) of ESMFold2 fast, ESMFold2 full and Protenix. In the PD-L1 back-test, recognised binders scored 0.64–0.84, and the values did not track binding strength. The engineered PD-1, reported to bind thousands of times tighter than natural PD-1, scored 0.84 against 0.83. Avelumab, the one marketed antibody that the screen recognised, scored 0.83. BMS-936559, the antibody that did not go beyond early-phase trials, scored 0.64–0.68. Nothing on the back-tests page is a binding measurement.